A database administrator is sent a plan that renames a column and wants to adjust the new definition herself. With the html-plan plugin's `doc-schema` block, which shows a data shape as text, she can comment on any line or press **Edit**, and her edit returns as a diff.

The author has two ways to prepare the block. When the shape already exists, `src="path" lines="a-b"` cites it and fills the block from the file. To show a change, the `diff` attribute is added, with `+` on added lines, `-` on removed lines and a leading space on all remaining lines:

```html
<doc-schema id="table" lang="sql" diff title="scheduled_messages">
<script type="text/plain">
 CREATE TABLE scheduled_messages (
   id       uuid PRIMARY KEY,
-  state    text NOT NULL,
+  status   text NOT NULL CHECK (status IN ('scheduled','sent','failed')),
   send_at  timestamptz NOT NULL
 );
</script>
</doc-schema>
```